**The cases in my Claude eval take PDFs in and produce plots. Do I need to write display code so reviewers can see them in the report?**

With the claude-api skill's full report viewer (`build-report.mjs`), no. It has prebuilt rendering for artifacts: input PDFs and images, computer-use screenshots, generated HTML, SVG or plots, and files the model wrote. Your eval runner only has to record each one as an attachment, an entry whose `ref` field holds the file's path.

The lite report (`build-report-lite.mjs`) renders none of these. It links each case's trace file, and reviewers open the paths in `ref` directly. Since the full viewer isn't extracted with the skill and is usually absent, check which builder you have before expecting previews.